An agent built on Claude Managed Agents and a script that sends Messages API requests reach Claude Sonnet 5.6 by different routes. For the agent, the procedure to follow is the Managed Agents steps for moving an agent to a new model. For the script, with its own `messages` array and request parameters, the right reference is the Claude Sonnet 5.6 migration guide, whose instructions address Messages API code. A team that has both kinds of integration uses each procedure for its matching part.